**Q: Wasn't it Scott Wu who came up with the Minecraft comparison about AI and building software?**

Wu repeated it, but he credited his colleague. In a Q&A with Anthropic, Wu, the CEO of Cognition, attributed the line to Walden Yan, co-founder and CPO of the company, which makes the AI software engineer Devin. Wu put it this way: "Walden has this line I've always loved: for so long we've all been living in survival mode of Minecraft, and pretty soon we're going to be in creative mode." He raised the comparison while explaining that far more people will get the chance to build their own software. The remark that followed was Wu's own: he said it really feels like living in "the golden age of software engineering."